Reminder removal, meaning an application injects a reminder into Claude API message history and drops it on the next request, has two costs on certain models. The prompt cache misses from the point of removal, and every thinking block after that point is invalidated. Both costs apply on Claude Fable 5.1 and 5.2, Claude Mythos 5.1 and 5.2, Claude Opus 5.5 and 5.6, Claude Sonnet 5.5 and 5.6, and Claude Haiku 5.5. Leaving earlier reminders in the history avoids the edit.